**`HANDLERS` in the fraud-review agent covers only data tools**

`HANDLERS` is the Python map that connects custom tool names to host-side handlers in the Claude Cookbook's MongoDB Atlas fraud-review agent for Claude Managed Agents. It contains only the five data tools. The `escalate` tool is left out deliberately: the gate loop, which processes the agent's tool calls, sends `escalate` to the human resolver instead of running a handler for it.